**A 402 on a request that the customer was meant to pay for**

If the billed organization's account holds nothing that can fund a customer-billed request, the Claude API can answer with HTTP status 402. Your back end can't tell from that response whether the customer lacks usable credit or has hit a spend limit, since the cause isn't stated. This applies to Linked billing (beta), which bills an app's requests to a linked Claude organization through Claude Platform OAuth. The related error is `linked_organization_spend_limit_reached`.